Linked billing, in beta since November 17, 2026, lets a Claude API product bill usage to a customer's Claude Platform organization, but the linked requests run in the product's organization. The rate limits, data retention, and encryption keys that apply are therefore those of the product's organization. The customer's own arrangements, like IP allowlists and zero data retention, don't apply to these requests.